Top shareholders are gathered for public companies, while five other research areas carry no such condition: an overview of HQ, founding, employees and leadership; a description of the business and its positioning; revenue, EBITDA, margins and growth; market cap, EV (enterprise value) and multiples; and recent developments and news. Claude is directed to research these areas when preparing a one-page strip profile of a company through `/one-pager`, a command of the Investment Banking plugin in Anthropic's anthropics/financial-services repository.